Priya has a new laptop and a finished bug fix for her team's mobile app. She wants it reviewed and opened as a GitHub pull request from her terminal session, but her first attempt stops with a note that a GitHub tool is missing.

She is using `/ship`, the Claude Code command that opens a pull request, has Claude review the change, and keeps Claude working on the pull request from her session (a watch). `/steward` starts a watch on a pull request that's already open. Both commands reach GitHub through the GitHub CLI, `gh`.

When either prints `GitHub CLI (gh) isn't installed` or `GitHub CLI (gh) isn't signed in`, the fix is the same. Priya installs `gh`, signs in from her shell, and then runs the command again:

```bash
gh auth login
```